A colleague asks Lena, who trains new support engineers, what actually happens after their server sends a question to `claude-haiku-4-5`. Her slide deck has a box labelled only "the model thinks", and she wants something more accurate.

Once Anthropic receives a request through the Anthropic API, Claude processes it in four main stages:

1. **Tokenization:** the input text is broken into smaller chunks called tokens.
2. **Embedding:** each token becomes a long list of numbers that represents all its possible meanings.
3. **Contextualization:** those numbers are refined according to the surrounding words, to find the most likely meaning.
4. **Generation:** an output layer calculates probabilities for the next word, a word is selected, and the process repeats.

Lena replaces her box with these four stages. Together they make up model processing, the third of the five phases in a request's lifecycle.